**The eval runner's trace output**

The eval runner in a hill-climbing flow (repeatedly changing a Claude-powered app and re-scoring it on a fixed eval) writes one trace per case it executes, whichever split the case belongs to. Its `traces/` directory therefore holds held-out test transcripts next to train transcripts. The analyzer, the subagent that reads transcripts and proposes each change, may see train cases only, so it must never be given that directory as a whole.